**One of our Claude Enterprise MCP tunnel installs predates 3.0.0, and my manager wants a stale-looking certificate revoked by Friday. I'm fairly confident which one it is. Go ahead?**

Hold off, even if you feel sure. On any release earlier than 3.0.0, the fingerprint of the certificate authority (CA) comes from your Anthropic account team, and you should revoke no certificate until they have provided it. Send that request now so the deadline stays reachable.

The fingerprint is what ties an install to a CA listed under **Certificates** on the tunnel's page. If your guess is wrong, requests fail immediately on any install that still uses the revoked CA, and they keep failing until an Owner (Owner or Primary Owner) adds it again or you replace it.